During an outage drill, a logistics dispatch assistant falls back from Claude Fable 5.1 to an older model that can't read Claude Fable 5.1's thinking, and the fallback code also shortens an earlier driver message. The drill runs with `prefix_mismatch_behavior` in `"error"` mode, returns 200, and reports only `model_binding_mismatch`. The engineer concludes nothing was edited.

That conclusion is unsafe. For each replayed `thinking` block, the Claude API runs the model check first: can the current model read a block from the model that produced it? Only afterwards does the prefix check ask whether the earlier conversation is unchanged. A block the older model can't read is dropped at the first step and never prefix-judged. A request that downgrades and edits at once therefore shows only `model_binding_mismatch`, even in `"error"` mode, hiding the edit for that one request. The shortened message still counts as an edit.